**`docker compose run --rm -T -e API_TOKEN setup`**

This command runs setup with a setup token for a Claude Enterprise MCP tunnel on Docker Compose. Start it from the first host's deployment directory and paste the token when prompted:

```bash
(
  printf 'Setup token: '; read -rs API_TOKEN; echo
  export API_TOKEN
  docker compose run --rm -T -e API_TOKEN setup </dev/null
)
```

The log closes with `init completed successfully`. Never run it on an added host, where setup can add a second certificate authority (CA) to the tunnel and replace that host's certificate. Research preview tunnels need release 3.0.0 or later.